**Where the Bundles and the cursor sit in a Claude Tag listing**

Code that reads a page of an organization's Claude Tag Bundles from the Claude API needs two things: the Bundles themselves and a signal about whether more pages remain. The Bundles, typed `BetaClaudeTagBundle` and ordered newest first, are in the `data` array. The signal is a string cursor that turns null once the final page is reached, held in `next_page`. These two fields make up the response of the beta List Bundles endpoint, `GET /v1/organizations/claude_tag/bundles`.